`thinking_mismatch_allowed` is an `input_transformations` entry type in the Claude Messages API (beta header `thinking-binding-controls-2026-08-01`). It marks a thinking block that failed the prefix check, the comparison of the block's `signature` with the system prompt, tools and earlier messages, on a request that got no error. This is possible on Claude Fable 5.1, for example, with `prefix_mismatch_behavior` unset. The block reached the model unchanged and was billed. The entry has a `path`, its `reason` is always `prefix_binding_mismatch`, and every thinking block after the edit receives one.